If an application should choose the exact point at which a Claude conversation is summarized, the matching Claude Platform feature is on-demand compaction. If it should instead set a token count and leave the timing to the API, which writes the summary automatically when that count is reached, the matching feature is threshold compaction, currently in beta. Both are supported side by side.